**Getting further help with an unresolved Claude Code issue**

A telemetry-specific Claude Code problem that survives the usual fixes can be pursued through the OpenTelemetry (OTEL) collector logs, the Prometheus targets page at http://localhost:9090/targets and the organization's firewall rules. For unresolved issues generally, the user can consult the official Claude Code Troubleshooting documentation and the Claude Code GitHub Issues, get diagnostics from `claude /doctor`, and file a bug report through `claude /bug`. These routes make up the "Getting Help" part of the troubleshooting guide in Anthropic's `claude-code-monitoring-guide` repository.